**Q: When `sent_by_user_id` is null in a Compliance API remote session transcript, I fill in the session's `user`. Any problem with that?**

Yes, that inference is not valid. In the Claude Compliance API's remote session messages response, `sent_by_user_id` identifies the human account that sent a turn on an agent-owned session. On user-owned sessions the field is often null, and a null there does not mean that the session's `user` sent the turn.

Substituting the session's `user` could therefore credit a turn to someone who did not send it. Keep the null as it is, and attribute a turn to an account through this field only when it holds an identifier.